**One entry for every department of a university**

A course-advising agent must read pages from dozens of department sites, each on its own subdomain of the university's address. The developer began typing them one by one, then wondered whether capital letters in some links needed separate entries too.

Neither effort is needed in Claude Managed Agents (beta header `managed-agents-2026-04-01`). A domain in the `allowed_domains` or `blocked_domains` list of `web_search` or `web_fetch` matches that host and every subdomain beneath it, and hostnames are compared without regard to case. Listing `example.com` therefore covers `docs.example.com` and `api.example.com`.

Coverage runs downward only. An entry of `docs.example.com` covers neither its parent `example.com` nor its sibling `api.example.com`. In the Python SDK, the `configs` entry for the whole university is:

```python
{"name": "web_fetch", "allowed_domains": ["example.com"]}
```

Listing a single subdomain instead suits an agent meant for one department.